The value `2026-10-21` appears as a header in the example curl requests that validate an external key against a customer's KMS through the Claude API. A caller of the Validate External Key endpoint (beta organization API) may send that header or leave it out, because it is optional there. Its type is string and its name is `anthropic-version`, so the full line reads `anthropic-version: 2026-10-21`.